A success response to a resent Create a plugin request in the Claude Platform Plugins API indicates that the first attempt almost certainly stored nothing. You resend the create after a `5xx` or a lost response to learn what happened. Because a marketplace normally holds only one plugin with a given name, a create that goes through suggests the name was still free. Go on with this new response.